# Editor's guide: keeping a product's voice on Claude Sonnet 5

A product's voice appears in more than its final answers. In an agent, it also shows in the progress updates, the short messages a user reads while a long task runs. This guide is for content editors who own both on a Claude Sonnet 5 application.

**Start by rereading.** Any new model might write long-form prose differently from its predecessor, and Claude Sonnet 5 is no exception. Where a product relies on a specific voice, collect fresh samples and re-evaluate each style instruction against the new baseline.

**Ask for warmth in words.** A tutoring app or community tool that wants a warmer, more conversational manner can add this to its prompt:

```text
Use a warm, collaborative tone. Acknowledge the user's framing before answering.
```

**Do not ask engineers to turn up randomness.** Requests to Claude Sonnet 5 that set `temperature`, `top_p` or `top_k` fail with a 400 error, a constraint that is new among Sonnet-class models. Those parameters come out during migration. When drafts feel samey, the remedy is a system-prompt instruction that describes the variety you want.

**Edit the updates too.** When the length or content of Claude Sonnet 5's progress messages doesn't suit the product, state plainly what they should look like and include samples. A lesson-planning agent might use:

```text
Progress updates should be two short sentences: what you finished and what comes next.
Example: "The reading list is done. I'm drafting the week-two exercises now."
```